**Troubleshooting: a Claude prompt cache entry expired sooner than expected**

*Symptom.* A Messages API request with `cache_control` streams a long answer. Two minutes after the stream ends, a follow-up with the same prefix goes out, and the prefix is not reused even though the default cache lifetime is 5 minutes.

*Cause.* The lifetime clock starts when the request that writes or reads the cache entry starts. It does not start at the end of the response, so generation time is spent out of the 5 minutes. After a response that streams for 4 minutes, roughly 1 minute remains for the follow-up to begin. A follow-up sent two minutes after completion arrives about 6 minutes after the clock started.

*What the late request does.* The system checks whether the prefix up to the cache breakpoint is cached from a recent query. Finding nothing, it processes the prompt in full and caches the prefix again once the response starts.

*Why it matters for cost.* Writing to the cache is priced above ordinary input. A write with the 5-minute TTL (time to live) costs 1.25 times the base input token price, and a write with the 1-hour TTL costs 2 times that price.

*Fixes.*

* Start the follow-up sooner. Each use of the cached content refreshes the entry for no additional cost.
* Budget the window from the start of the previous request, subtracting the time that its response takes.
* Move to the 1-hour cache duration if 5 minutes cannot cover the gap, and accept the higher write price.